**Design note: a model router that falls back from Claude Opus 4.6**

Our router sends Claude API traffic to Claude Opus 4.6 and can redirect it to a current model. Capacity limits need no special handling at the numeric level: Claude Opus 4.6, Claude Fable 5.2, Claude Opus 5.6, Claude Sonnet 5.6 and Claude Haiku 5.5 each list a 1M-token context window and 128K max output. Thinking and price do need handling.

**Thinking.** Adaptive thinking means the model sets its own amount of thinking, guided by the effort parameter. The router standardizes on it. It does not send `budget_tokens`, the control for manual extended thinking, because that mode is deprecated on Claude Opus 4.6.

**Effort.** An omitted effort value resolves differently by target:

| Target | Adaptive thinking | Default effort |
| :-- | :-- | :-- |
| Claude Opus 4.6 | Supported | `high` |
| Claude Fable 5.2 | Always on | `high` |
| Claude Opus 5.6 | Always on | `medium` |
| Claude Sonnet 5.6 | Always on | `medium` |
| Claude Haiku 5.5 | Supported | `medium` |

A redirect from Claude Opus 4.6 to Claude Opus 5.6 would lower the default from `high` to `medium` and land on a model where adaptive thinking is always on. The router therefore attaches an explicit effort value to every request.

**Price.** Measured in base input / output dollars per million tokens, Claude Opus 4.6 costs $5 / $25. Three fallbacks have lower rates: Claude Opus 5.6 at $4 / $20, Claude Sonnet 5.6 at $2 / $10, and Claude Haiku 5.5 from $0.10 / $0.50. Claude Fable 5.2, at $8 / $40, is the one target with higher rates, so routing to it requires a flag.